**My first `claude plugin eval` run shows almost no difference between WITH and W/OUT, and the Skill grader is failing. Is my plugin broken?**

Probably not. This is the most common first result when evaluating a Claude Code plugin. `Δ` is the case's score with the plugin (`WITH`) minus its score without it (`W/OUT`). A `Δ` near zero together with a failing `tool_used: Skill` grader means Claude isn't choosing your skill when the request is phrased naturally.

Edit the skill's `description`, then run the suite again from the plugin root and compare the new table with the old one:

```bash
claude plugin eval .
```

Plugin evals need Claude Code v2.1.269 or later, and every run is a real model call counted against your plan's usage or API bill.